# More than the current address

In a genealogy assistant, Claude compares parish records across several archive tabs. The developer's first idea is to send back one string, the address of the page in front.

A driver for the browser toolset class, in beta in the Python and TypeScript SDKs, gives a fuller picture through its required state report. The report has two parts. `tabs` holds one entry per open tab, with `tab_id`, `title`, `url`, and a boolean `active` that is true when the tab's id equals the backend's active tab. `state_changes` holds what changed since the last report.

In Python, the subclass of `BetaAbstractBrowserToolset20260801` returns a `BetaBrowserState` built from `BetaBrowserStateTabEntryParam` objects. `self.backend` is your own browser automation wrapper:

```python
def _browser_state(self, context: BetaToolsetCallContext) -> BetaBrowserState:
    return BetaBrowserState(
        tabs=[
            BetaBrowserStateTabEntryParam(
                tab_id=tab.id,
                title=tab.title,
                url=tab.url,
                active=tab.id == self.backend.active,
            )
            for tab in self.backend.tabs()
        ],
        state_changes=self.backend.drain_changes(),
    )
```